# Briefing: Class III Devices in the Clinical Trial Protocol Skill

**Context.** Step 1 of the Clinical Trial Protocol skill, found in Anthropic's GitHub repository `anthropics/healthcare` under `references/01-research-protocols.md`, is called "Research Similar Clinical Protocols and Evidence". It directs Claude to study comparable trials, FDA guidance documents and published protocols so that the findings can inform a new clinical protocol.

**Routing.** The pathway decision in Step 2A.2 sends a Class III device, which the skill labels high-risk, to the PMA Research Track. PMA means premarket approval. A Class II (moderate-risk) device goes elsewhere: to the 510(k) Research Track, with the De Novo Track considered if the search finds no predicate devices.

**What the PMA track collects.** Step 2A.3a is for Class III devices only. Claude is told to query the PMA Database for the device type and to draw the following from 3-5 approved PMAs:

- PMA number, device name and manufacturer
- approval date, with recent approvals prioritized
- clinical trial design: RCT (randomized controlled trial), single-arm, sample size
- primary endpoint and success criteria
- pivotal study requirements: number of trials and duration
- post-approval conditions, if any

**Related clinical references.** In its "IDE/Clinical" category, the skill lists two further resources. 21 CFR 812 is used to determine whether a device has significant risk (SR) or non-significant risk (NSR) status. The FDA's Clinical Trials Overview page is the reference for trial design guidance.

**Caveat.** The skill's README states that its protocols are preliminary, are not medical, legal or regulatory advice, and require professional consultation.